After rebuilding a test server under its old name, a QA engineer finds that Claude Desktop won't open a remote session to it. He adds `StrictHostKeyChecking no` to the host's entry in `~/.ssh/config`, and the connection is still refused.

The rebuilt machine presents a host key that differs from the one on record. When Claude Desktop connects through the device's OpenSSH client, such a key is refused whatever the entry's `StrictHostKeyChecking` says, so his edit changes nothing. The key on record has to match the server's key. The exception is another SSH setting that applies to the host and turns that check off. One example is `NoHostAuthenticationForLocalhost yes`, which does so for a host on a loopback address.